**The `table` block on the Word path of `k12-lesson-differentiation`**

The `table` block is the required form for tabular content when the `k12-lesson-differentiation` skill renders `differentiation.json` to Word. Data tables, "complete the table" tasks and row-and-column organizers all use this shape:

```
{"type": "table", "headers": [...], "rows": [[...]]}
```

A row of empty strings renders as ruled writing space. Drawing a table inside a `text` field is forbidden, since markdown pipe rows, box-drawing characters, ASCII art and symbol glyphs (■, □) print literally on the page and fail print-safety.